A ticketing platform for local theaters calls the Claude API during its production deploy in GitHub Actions, and the team wants a person to approve the deploy before that job can get credentials. Workload Identity Federation (WIF) supports this through the federation rule, which matches claims in GitHub's identity token to determine which runs receive a short-lived Anthropic access token. For environment-gated deployments, the token's `sub` claim has the form `repo:<owner>/<repo>:environment:<name>`.

The setup has two parts. In the rule's `match` block, pin the prefix to the deployment environment:

```json
"subject_prefix": "repo:your-org/your-repo:environment:production"
```

In GitHub, gate the `production` environment with required reviewers. Runs whose `sub` ends in `ref:...` or `pull_request` do not match this prefix, so the rule covers the production deploy jobs of that one repository.